After filtering out rules and hooks, Dana, a platform analyst, still has a pile of Claude Code interruptions from v2.1.308 logs that nobody can explain.

The `category` attribute on the OpenTelemetry event `claude_code.safety_event` sorts them:

- `"safety_check"` is a built-in safety check, such as for Read, Edit, or Write outside the working directories. The detail is in `circuit_breaker`, such as `"outsideReadsBlocked"`.
- `"static_analysis"` concerns how a Bash or Monitor command is written, such as one too complex to analyze.
- `"sandbox_override"` is the prompt to run a command outside the sandbox.
- `"other"` is a refusal that no other value describes.

The last three give their detail in `reason_code`. Only v2.1.307 through v2.1.311 send the event, until a session's next feature-flag refresh if it fetches flags. For refused calls on v2.1.312 and later, Dana uses the `tool_decision` event.